**True or false: five claims about the Claude Java SDK, with answers**

Decide on each statement before reading the answer beneath it.

**1. "Any system prompt can be cached, however it is passed."**
False. The `.system(String)` overload has no way to carry cache control. For prompt caching, the system prompt goes in as a list of `TextBlockParam` through `.systemOfTextBlockParams(...)`.

**2. "Counting tokens reuses `MessageCreateParams`."**
False. Token counting has a dedicated type, `com.anthropic.models.messages.MessageCountTokensParams`, and the count comes back as a `long`:

```java
long tokens = client.messages().countTokens(
    MessageCountTokensParams.builder()
        .model("claude-opus-5-6")
        .addUserMessage("Hello")
        .build()
).inputTokens();
```

**3. "When Claude Fable 5.2 refuses a request, another model takes over automatically."**
False unless the caller asked for it. Refusal fallbacks are opt-in, and without them a refused request simply stops. For that reason, new code that targets `claude-fable-5-2` should send the server-side `fallbacks` parameter by default. It belongs on the beta messages call, with the beta header `server-side-fallback-2026-07-01`.

**4. "Java code can still use refusal fallbacks on a provider that lacks server-side support."**
True. Besides the server-side `fallbacks` parameter there is a client-side form, `BetaRefusalFallbackInterceptor`, meant for such providers. The Java SDK repo demonstrates it in `anthropic-java-example/src/main/java/com/anthropic/example/FallbacksExample.java`.

**5. "The beta builder adds content blocks with `addUserMessageOfBetaContentBlockParams`."**
False. The non-beta and the beta `MessageCreateParams` builders share one method name, `.addUserMessageOfContentBlockParams(...)`. Only the list elements differ. The non-beta builder accepts `ContentBlockParam` items, while the beta builder accepts `BetaContentBlockParam` items, for example `BetaContentBlockParam.ofImage(BetaImageBlockParam.builder()...build())`.